**`environment_id` for Claude Managed Agents sessions on Amazon Bedrock**

In Claude Managed Agents on Amazon Bedrock (beta), the `environment_id` field of a new session holds the Amazon Resource Name (ARN) of the sandbox that runs the session's tools. Amazon Bedrock has no environments API, so the ARN itself selects the sandbox. The ARN of an AgentCore Runtime, or of one of its endpoints, places the tools in your AWS account. The self-hosted environment ARN of your Amazon Bedrock project places them on your own machine. The field is spelled `environmentId` in Java, `environmentID` in PHP, and `EnvironmentID` in C# and Go.